A plugin that is missing altogether from an SSH host in a Claude Desktop remote session may never have been copied. This happens when nothing but the device's Claude Code managed settings installs and turns on the plugin. It happens when a host launcher finds Claude Code by itself and is absent from the host's managed settings, whereas a launcher named there lets hooks be copied. It also happens to a plugin with hooks declared in its manifest, either when those hooks stay on the device or when the app is older than Claude Desktop 20.3155.0.